Students in a robotics club use a Python helper in which Claude writes motor-control code into a `write_file` tool. Occasionally the helper dies with a `ValueError` in the middle of streaming.

The tool has `eager_input_streaming: true`, so the Claude API passes its JSON along unvalidated. When that JSON cannot be parsed at all, the Python SDK raises `ValueError` from the stream iterator. The guard belongs around the whole `with` block:

```python
for attempt in range(3):
    try:
        with client.messages.stream(**params) as stream:
            for event in stream:
                show(event)
            message = stream.get_final_message()
        break
    except ValueError:
        continue
else:
    raise RuntimeError("tool input could not be parsed")
```

The `tool_use` block never completed, so there is no `tool_use_id` to answer with an error result, and the request is re-issued. The retries are capped, and typed errors such as `RateLimitError` are left to propagate. Schema validation is still required, since malformed input often raises nothing.